Administering Claude Models on Google Cloud (Anthropic managed) comes with two limits that a Claude API administrator should plan around. Scripts written against the Admin API will find most of it missing on this platform. Web-based administration is gated as well: a person starts in the Google Cloud console and, among the predefined roles, must hold `roles/claude.admin`. Neither `roles/claude.user` nor `roles/claude.viewer` is enough to get into that interface, the Claude Console.